**Q: I've shipped plenty of Messages API features. Is hardening a computer use deployment any different, and what should the sandbox look like?**

It is different. Giving Claude screenshot, mouse and keyboard control through the computer use tool brings unique risks that standard API features don't have, and they grow when the environment touches the internet. Three recommended precautions shape the sandbox:

1. Run it in a dedicated virtual machine or container with minimal privileges, which guards against direct system attacks and accidents.
2. Keep sensitive data, such as account login information, away from the model to prevent information theft.
3. Restrict internet access to an allowlist of domains, which cuts exposure to malicious content.

A fourth precaution sits outside the sandbox: have a human confirm consequential decisions and anything that requires affirmative consent.